The image-then-text recommendation for Claude vision says to place `image` content blocks ahead of the text that asks about them. Vision-capable models such as `claude-opus-5-6` work best in that order, much as text prompts get better results when long documents come before the query. It is a preference and not a requirement. Images that follow the text, or that are interpolated with it, still perform well, so the ordering is worth adopting where the use case allows.